Priya leads a small team at a logistics firm that is building an AI system to work through multi-step jobs: it decides on a course, carries out the steps, and changes direction as results come in. She knows how to write instructions for a single question and answer, but she wants to learn how that knowledge carries over to a system of this kind.

A session from Anthropic's Code with Claude event addresses her question. It is titled "The Prompting Playbook", and its subject is "How to apply core prompting principles to agentic systems that plan, act, and adapt." That description matches what her team is building.

Because the session was recorded, Priya can view it afterward. She opens its page at https://claude.com/code-with-claude/session/ldn-the-prompting-playbook and selects "Watch recording".